An application that highlights a cited passage in a plain text document needs to know which document was cited and which characters. The Claude API supplies the document through `document_index` and `document_title`, the range through a 0-indexed `start_char_index` and an exclusive `end_char_index`, and the passage through `cited_text`. A citation with these fields has the type `char_location`:

```json
{
  "type": "char_location",
  "cited_text": "The grass is green. ",
  "document_index": 0,
  "document_title": "My Document",
  "start_char_index": 0,
  "end_char_index": 20
}
```